**Which CSS variables does Claude actually give an MCP App?**

They arrive in `styles.variables`, a field of the `hostContext` object that Claude passes to the widget when it connects. The CSS custom properties fall into seven families: `--color-background-*`, `--color-text-*`, `--color-border-*`, `--color-ring-*`, `--font-*`, `--border-radius-*` and `--border-width-*`.

Call `applyHostStyleVariables` from `@modelcontextprotocol/ext-apps` to write them onto `:root`, and then reference them directly. Fallback values keep the widget readable when it renders outside a host:

```css
body {
  font-family: var(--font-sans, system-ui, sans-serif);
  color: var(--color-text-primary, light-dark(#141413, #faf9f5));
}
```

The design guidelines list every variable with its light- and dark-mode value.